A dairy cooperative's developer wants a daily digest of what happened in the company's Claude organization and reuses a key that already reads chats. The call to the Compliance API's Activity Feed, `GET /v1/compliance/activities`, fails with a 403 `permission_error`:

```text
Missing required scopes. Got: ['read:compliance_user_data'] Needed one of: ['read:compliance_activities', 'read:org_audit']
```

The endpoint accepts either listed scope, and this key has neither. Two paths commonly lead here. A Compliance Access Key (`sk-ant-api01-...`) was created without `read:compliance_activities`, or a Console Admin API key (`sk-ant-admin01-...`) was created while the Compliance API was not enabled for the organization.

Compliance Access Key scopes are immutable after creation, so the developer creates a new key that includes `read:compliance_activities`. The alternative is a Console Admin API key that carries the scope, which excludes any key made while the Compliance API was not enabled.